**Is a Verification Portal enrollment link single-use, and does a new one revoke the old?**

*I figured these behave like password reset links: one click and done, with older ones invalidated when I issue another. Is that how the Claude API's user profile enrollment links work?*

Neither assumption holds. An enrollment link, which lets an end customer link their user profile to their Anthropic organization, can be opened more than once until it expires, about an hour after creation. Every call to `POST /v1/user_profiles/{id}/action_urls` returns a fresh link, so replacing an expired one takes just another call. Issuing a new link doesn't cancel the earlier ones, which means several links for the same user profile can be valid at the same time.